"Do I have to write every capability myself?" asks the developer of a public library's reading-list assistant. The assistant needs general working abilities, and it also needs one action that only this library has: placing a hold in its catalog system.

Claude Managed Agents offers tools in both forms. It provides a built-in toolset, which the developer does not have to define. It also accepts custom tool definitions, which describe actions specific to a product. For the library, the sensible order is to check what the built-in toolset covers, then write a custom tool definition for placing holds, since that action depends on the library's own catalog.

The Tools documentation for Claude Managed Agents, under `https://platform.claude.com/docs/en/managed-agents/` on platform.claude.com, describes the built-in toolset, custom tool definitions and the wire format for tool results.